**Batch API for running evals**

The Batch API processes requests to Claude models asynchronously. It runs the same models at half the price on both input tokens and output tokens. An eval, a set of cases that you run every model on, suits it well because nobody waits on an eval's answers. Sending the eval through the Batch API lowers what the eval itself costs to run.